Nayid Orozco, AI Solutions and Delivery Manager at Prosper Global, described the rollout of Claude in CARM, the organization's Community Accountability Reporting Mechanism, as "less about the technology and more about people." He meant training focal points, the staff who handle community feedback in each country, to write prompts and, just as importantly, to sanity check what Claude returns. The team was expanding only as its testing gave it confidence.